**What an unset `Thinking` property means across Claude Opus versions**

In the Anthropic C# SDK, a request may leave the `Thinking` property of `MessageCreateParams` unset. The same omission has different effects on different models, and code that moves between versions has to account for that.

On Opus 4.7 and Opus 4.8, an omitted `Thinking` gives a request with no thinking at all. To get adaptive thinking, the mode in which Claude decides for itself when and how much to think, the caller has to send `ThinkingConfigAdaptive`.

Claude Opus 5 reverses the default. Thinking is on unless the caller says otherwise, and leaving the property out runs adaptive thinking just as `ThinkingConfigAdaptive` would. Switching it off is still possible within a limit tied to effort, the setting exposed as `OutputConfig.Effort`. `ThinkingConfigDisabled` is accepted when effort is `high` or lower. Combined with `xhigh` or `max`, it draws a 400. The default effort on Claude Opus 5 is `high`, which falls inside the accepted range.

Claude Opus 5.5 and Claude Opus 5.6, along with Claude Sonnet 5.6, remove the off switch. Thinking is always on for these three. An unset property again equals `ThinkingConfigAdaptive`, but `ThinkingConfigDisabled` fails with a 400 whatever the effort, and so does a thinking budget. The control for depth of thought is `OutputConfig.Effort`, whose default on these models is `medium`.

A program that moves from Claude Opus 5 to Claude Opus 5.6 without setting either value therefore keeps adaptive thinking, while its effort changes from `high` to `medium`.